The Bash tool can run Python scripts for a Claude Agent SDK agent once two things are in place, per the Claude Cookbook tutorial "The chief of staff agent" (September 12, 2025). The scripts must be somewhere the agent can reach, such as `chief_of_staff_agent/scripts`, and the agent needs context on what they are and how to call them. For the main agent that context goes in CLAUDE.md, its memory file; for a subagent it goes in that subagent's own MD file.